**I'm a solo employment lawyer with about a dozen clients. Is there something in Anthropic's employment-legal plugin that stops one client's details from bleeding into work for another?**

Yes, the matter-workspace skill does that. It is part of the employment-legal plugin (the Employment Counsel Plugin) in Anthropic's claude-for-legal GitHub repository. A matter workspace holds the context of one client or engagement apart from all the others, and the skill creates, lists, switches, closes and detaches those workspaces so that context from one client engagement does not leak into another. The skill describes itself as "the thin file-management layer" behind that separation. Its intended users are multi-client practitioners in private practice, whether solo, at a small firm or at a large firm, so a solo practice like yours is the kind it covers.